**An assistant that shows its work for research, academic and professional use**

Research, academic and professional work often treats accuracy and attribution to sources as critical. An AI that behaves like a black box fits such work poorly, since people cannot see what its answers rest on. What suits these contexts is a transparent research assistant whose work is on display. Claude, including Claude on Amazon Bedrock, takes on that role for PDFs when citations are enabled, the feature that points information in its answers back to the documents it came from.